Hiro has noticed the same retry logic copied into three parts of his Claude Code plugin, with staging settings scattered among them. As the sole maintainer, he wants a home for shared code and another for settings.

The advanced example in the plugin-structure skill (plugin-dev plugin, Anthropic's claude-plugins-official repository) keeps reusable code in `lib/`, on the grounds that shared libraries reduce duplication. It has three parts: core utilities for logging, config and auth; integrations with external services, namely Datadog for metrics, PagerDuty for alerts and Slack for notifications; and utils for retry and validation. A separate `config/` directory holds per-environment settings and reusable deployment templates.

```
lib/
├── core/
├── integrations/
└── utils/
config/
├── environments/
└── templates/
```

Following it, Hiro's retry code goes in `lib/utils/retry.js` and his staging values in `config/environments/staging.json`.